**Looking up settlement information from Claude**

The next settlement date and instant settlement rates each have a tool named for them: `get_next_settlement_date` and `get_instant_settlement_rates`. Four more names cover on-demand charges, daily limit, eligible funds and settlement activation status: `get_on_demand_charges`, `get_on_demand_daily_limit`, `get_on_demand_eligible_funds` and `get_on_demand_settlement_activation_status`. Claude gets this group of six settlement tools from the Cashfree connector on the Claude marketplace.